**Which settings file wins when two of them disagree?**

Q: I figured my global `~/.claude/settings.json` overrides whatever a repo says. My Python Agent SDK app behaves otherwise. Am I wrong?

A: You have the order reversed. When the Python Agent SDK (`claude-agent-sdk`) loads more than one settings file, the user file ranks last. Most settings follow this precedence, highest first:

1. Local settings in `.claude/settings.local.json`
2. Project settings in `.claude/settings.json`
3. User settings in `~/.claude/settings.json`

For a setting that follows this order, a project value beats your user value, and a local value beats both. The order covers most settings, not all of them. It also only matters among the files actually loaded, which you control through `setting_sources` in `ClaudeAgentOptions`.